Logging for compliance and audits, making past webinars or podcasts searchable, backfilling transcripts in bulk, and supplying material for QA (quality assurance) scoring all draw on transcripts of media that is already stored. The `scribe` skill, part of the partner-built Zoom plugin for Claude in the anthropics/knowledge-work-plugins repository, gives these as the common downstream uses of running Zoom Scribe in batch mode over an S3 archive.